Quality, latency, and cost on Claude Sonnet 5.5 all move with how much the model thinks, and the main setting for that amount is called effort. An application migrating from Claude Sonnet 5 shouldn't reuse its old value, because identically named levels now produce different amounts of thinking. Testing the levels again on the application's own evals is how to choose the effort setting for Claude Sonnet 5.5.